Midway through a model migration, the lead of a real-estate listing writer built on Claude is asked by finance what each generated listing costs. When he set up the eval through `/claude-api build-eval`, he chose only output length and format adherence as extra measurements, and he assumes the spend data was never captured.

The underlying data is there. In that workflow, the chosen side-channel metrics (per-case measurements beyond output quality) are stored as `perf_fields` in `_state.json`, and that choice governs only what is displayed. Whatever was picked, the eval runner records `model` and `usage` for every case. Because those two values are always kept, `cost_usd` can be added later when someone changes their mind.

He adds `cost_usd` to the displayed metrics and gets a cost column alongside length and format adherence. Leaving cost out at setup hid a column without stopping the runner from recording usage.